**Signed-in principal: KMS permissions for a CMEK attach**

The signed-in principal is the identity you are using when you attach a customer-managed encryption key (CMEK) on Claude Platform on AWS. It must hold all three of these permissions on the key:

- `kms:DescribeKey`
- `kms:Encrypt`
- `kms:Decrypt`

Missing permissions are one of the known causes of a failed attach on this platform. Note whose permissions these are: they belong to the principal you are signed in as.